A ticketing platform for community theatres wants Claude's replies to follow a JSON schema generated from its `Order` Pydantic class. Its code passes that schema as a plain dictionary to the beta create call, and the keyword it used on 0.x stops working on version 1.x of the `anthropic` Python SDK.

On `client.beta.messages.create()`, the `output_format` parameter is gone in 1.x. A raw schema dict now goes under the `format` key of `output_config`:

```python
# 0.x
client.beta.messages.create(..., output_format={"type": "json_schema", "schema": Order.model_json_schema()})

# 1.x
client.beta.messages.create(..., output_config={"format": {"type": "json_schema", "schema": Order.model_json_schema()}})
```

When the call already passes an `output_config`, for example with `effort`, `format` merges into that same dict. Only the dict form moves: `output_format=Order`, with a class as the value, remains valid on the `parse()`, `stream()` and `tool_runner()` helpers.